**Can a system prompt cap how often Claude searches the web?**

*My system prompt says "search at most three times." Is that enough to guarantee the limit?*

Treat that sentence as steering only. A system prompt can shift how readily a model such as `claude-opus-5-6` reaches for the web search tool, either nudging it to search more or to favor answering from what it knows. An enforced ceiling comes from the `max_uses` parameter, which limits how many searches can run in a turn. In the Messages API it sits on the tool definition:

```json
{"type": "web_search_20250305", "name": "web_search", "max_uses": 3}
```

The two controls do different jobs: the prompt shapes the tendency, and `max_uses` sets the hard number. Claude Managed Agents provides web search without `max_uses`.